**A tool or skill in place of an inline reference document**

A tool or skill can hold a large reference document for a Claude API application, letting Claude retrieve sections on demand so the full text no longer travels in every prompt. Two conditions favor leaving the document inline. The first is that most calls consult most of it anyway, since a document in the cached prefix (the part of the request served through prompt caching) is cheap. The second is that the eval shows misses on cases that hinge on rules the model now has to go looking for.